**Q: Building a little CLI that tails a Claude Managed Agents session. Cleanest PHP way to show only what the agent says and ignore the rest?**

Use `match` on the event type. The agent's replies arrive as `agent.message` events, and each one carries an array of blocks in `$event->content`. Walk that array and print the blocks whose `type` is `text`:

```php
foreach ($stream as $event) {
    match ($event->type) {
        'agent.message' => array_walk(
            $event->content,
            static fn($block) => $block->type === 'text' ? print($block->text) : null,
        ),
        default => null,
    };
}
```

The `default => null` arm covers all other event types without output. `$stream` comes from `$client->beta->sessions->events->streamStream(...)`, opened with a streaming Guzzle transporter. This snippet handles display only; the complete loop also answers paused tool calls, breaks on an idle event whose stop reason isn't `requires_action`, and then closes the stream.